# Worked example: from localhost to a custom connector in Claude

Priya has an MCP server running on her laptop at `http://localhost:3000/mcp`, and her company uses Claude on a Team plan. She wants to try the server in Claude.

She begins with the MCP Inspector, the tool to use before connecting a server to Claude for verifying protocol compliance, exercising the auth flow, and inspecting tool schemas. With the server running, she uses the Inspector's command-line mode in a terminal:

```bash
npx @modelcontextprotocol/inspector --cli http://localhost:3000/mcp --transport http --method tools/list
```

The output lists the tools her server advertises. To call one of them, she changes `--method` to `tools/call` and adds the `--tool-name` and `--tool-arg` options.

Next she needs an address that Claude can reach. Because Claude contacts servers from Anthropic's infrastructure, a server on her machine requires a public URL. She starts an `ngrok` tunnel; Cloudflare Tunnel would serve the same purpose. The tunnel makes her server reachable from the public internet, so she leaves its authentication turned on.

The tunnel URL now has to be added as a custom connector, a connector that Claude reaches by URL instead of through a directory listing. That process starts at https://claude.ai/customize/connectors. On Team and Enterprise plans an Owner adds the connector for the organization, and Priya can't add it herself, so she sends the tunnel URL to an Owner and asks.

She keeps the same arrangement when she later iterates on an MCP App, since a tunneled local server is the recommended pattern for that work too. When she finishes testing, she shuts the tunnel down.